Productivity, a Claude marketplace plugin, includes a two-tier memory system whose job is to teach Claude the user's shorthand. The plugin's listing illustrates this with a sample request: "ask todd to do the PSR for oracle". According to the listing, Claude then knows exactly who is meant, what is being asked for, and which deal is involved.